FHIR servers holding Claim resources are a supported starting point in the LOAD-CLAIMS guide of the anthropics/healthcare fraud-detection skill. Claude asks for the server's base URL and a bearer token, or for an ndjson export, which it can sample:

```
head -n 5 *.ndjson | jq '.resourceType, .item[0], .diagnosis[0]'
```

The `ingest.js` converter maps `Claim.item[]` to claim lines, `Claim.diagnosis[]` to diagnoses, and `Claim.provider` to `billing_npi`.